A general counsel is forwarded a review prepared by someone on her team. Before reading further she needs to know whether the agreement was measured against her company's own negotiating positions or against general market norms.

If the review came from the `/review-contract` skill in Anthropic's Legal Productivity Plugin, the opening block answers her:

```
## Contract Review Summary

**Document**: [contract name/identifier]
**Parties**: [party names and roles]
**Your Side**: [vendor/customer/etc.]
**Deadline**: [if provided]
**Review Basis**: [Playbook / Generic Standards]
```

Review Basis is the line she wants. "Playbook" means the organization's configured standard positions were used. "Generic Standards" means the baseline was widely-accepted commercial standards, an option the skill offers when no playbook is found. The block also names the document, the parties with their roles, the side the user is on, and the deadline if one was given.